The beta named `compact-2026-09-04` has to accompany keep-tail compaction on the Claude Messages API, the technique of summarizing older turns and placing recent ones verbatim behind the summary block. Both the compaction request and the request that follows it carry the beta. The Python SDK takes it as an argument to `client.beta.messages.create`:

```python
betas=["compact-2026-09-04"]
```

Amazon Bedrock (bedrock-runtime) handles it differently. There the feature is available through the InvokeModel API, and the beta is sent in the request body.